The VideoDB plugin in the Claude marketplace includes both skills and slash commands. The skills are named `screen-recorder`, `transcribe-video`, `vertical-shorts-and-reels`, `video-clips`, `video-editor` and `video-search`. The commands are `/clip`, `/find`, `/setup`, `/shorts`, `/subtitles`, `/summarize` and `/transcript`. In the listing's usage lines, the commands carry the plugin's prefix, as in `/videodb:clip` and `/videodb:find`.